**What to have ready before connecting Linear**

Hana is a consultant who has booked fifteen minutes with a client's admin so that Claude can start posting Linear updates from project threads. She is preparing a checklist and has guessed at a username, a password, a workspace address and a list of domains.

Her list can be much shorter. The connect form for Claude Tag's Linear connector has two fields:

| Field | Value |
| :- | :- |
| Claude's API key | The API key from Linear |
| Allowed websites | `api.linear.app` (preset) |

Since the second field arrives already filled in, the value to bring is the Linear personal API key, which starts with `lin_api_` and should come from a dedicated Linear seat for Claude. The admin reaches the form through **Organization settings > Claude Tag > Claude's connectors** by clicking **Add** and selecting **Linear**.